Where parsed Claude replies should be, a Discord quiz bot built on `asyncio` now holds objects its scoring code cannot use. The bot fetches each reply together with the HTTP response and then parses it on a plain line with no `await`, as it did before upgrading.

The feature in use is `.with_raw_response`, which returns the HTTP-level response. On the async client of the `anthropic` Python SDK 1.x, four methods of that result must be awaited: `parse()`, `json()`, `text()` and `read()`.

```python
# raw is an async .with_raw_response result
message = await raw.parse()
payload = await raw.json()
as_text = await raw.text()
as_bytes = await raw.read()
```

In 1.x `text()` and `read()` also replace the old `.text` and `.content` attributes. A type checker run with 1.x installed flags nearly every missed call site.